**Stopping renewals and auto-reload from using a card**

A subscriber who wants a particular card kept out of future Claude renewals and auto-reload should take it off the saved payment methods. On Pro, Max, and Ultra plans bought on the web, that exclusion lasts unless the card is added again. The action that achieves it is "Remove", chosen for that card in Settings > Billing.